The ZoomInfo connector for Claude accepts searches written in natural language. ZoomInfo's Claude marketplace listing puts the searchable pool at 100M+ companies and 500M+ professionals. Beyond locating a company or a person, the listing says users can track job changes and look at employment history. Both counts are ZoomInfo's figures, as stated on its listing.